Making edits and cutting clips are two of the jobs Claude can do on a user's recordings, and several named tools serve that work of creating and managing edits. They include `editing_create_edit_from_recording`, `editing_clone_edit` and `editing_cut_time_ranges`, together with `editing_apply_verified_edit_plan` and `editing_batch`. Two more, `editing_get_revision` and `editing_compare_revisions`, are named for revisions. All seven belong to the connector for Riverside, the video and podcast platform listed in the Claude marketplace.